The laptop that Dele uses for his dental-clinic scheduling app also holds unpushed branches and a folder of deploy scripts. He is about to let a team of Claude agents poke around the project and wonders what they can touch.

Anthropic's orchestration mode example, a single-file Claude API agent loop with a Python version on `claude-opus-5-6`, gives the model a bash tool. That tool executes whatever commands the model writes straight on Dele's machine, with no sandbox in between. The mode also fans work out to subagents, so several of these command-running agents work in parallel, up to this cap:

```python
MAX_CONCURRENT = 10
```

Dele should run the example only in a directory and an environment he is comfortable exposing. Before he adapts it for anything beyond local experimentation, he needs to add sandboxing.